Which control actually limits what an overnight tuning loop may do? An HVAC company's developer asks this before leaving a furnace-troubleshooting bot to improve unattended, and he guesses it is the check that halts the runner when eval files change.

In `/claude-api hillclimb`, Claude's loop for improving an app against a fixed eval, the security boundary is the session allowlist entry: the permission he grants for the runner command. The check he had in mind, the harness-integrity gate, only detects changes by hashing the runner, its lockfiles and the files in `_state.json.harness_paths`. It is not a second boundary, and it cannot stop an agent that can already write anywhere the user can. The scope of the allowlist does that job, so he allows exactly one command, the eval runner, and nothing broader.